**Where a prompt-injected agent can send data from a Kubernetes sandbox**

Whatever a prompt-injected agent reads, it can send to any address within its sandbox's reach. For self-hosted Claude Managed Agents (beta) running on Kubernetes under Anthropic's Helm chart, that reach covers the public IPv4 internet unless you change the defaults. The cloud metadata server and private address ranges are already off limits. To close off further addresses, such as your cluster's Kubernetes API endpoint, list them under `egress.clusterCIDRs` in the values for the `cma-sandboxes` chart, and its default network policies block them too.